An epigenomics researcher has a matrix of cells by peaks, and the groups her model produces are blurry and hard to interpret.

For poor clustering with PeakVI, one of the scvi-tools models, the troubleshooting guide in the Bio-Research plugin of Anthropic's anthropics/knowledge-work-plugins repository offers two changes to the input. The first is to use more variable peaks: scikit-learn's `VarianceThreshold(threshold=0.05)` is fitted on `adata.X`, and only the peaks it supports are kept. The second is to binarize the data, so that every value above zero becomes 1 and every other value becomes 0, stored as `np.float32`. Here `adata` is her AnnData dataset and `np` is NumPy.

```python
from sklearn.feature_selection import VarianceThreshold
selector = VarianceThreshold(threshold=0.05)
adata = adata[:, selector.fit(adata.X).get_support()].copy()

adata.X = (adata.X > 0).astype(np.float32)
```